Two patterns in older Messages API code can draw a 400 error from Claude Sonnet 5.6. One is closing the `messages` list (`Messages` in C# and Go) with an assistant turn that the developer has already started writing, known as prefill. The other is setting `temperature`, `top_p`, or `top_k`, known as the sampling parameters. Migrating to `claude-sonnet-5-6` means removing that final prefilled assistant turn and leaving all three parameters out of the request.